Someone who wants to search Airbnb listings from Claude, narrow the results with advanced filters and then pull up detailed information on a particular property can find an extension for this in the plugin marketplace on claude.com. It is packaged as a Desktop Extension, its marketplace page calls it "comprehensive", and its name is Airbnb Search & Listings.